**Gaps a cloud firewall can leave on a runner VM**

The cloud's own DNS resolver and metadata server may stay reachable even with the cloud's firewall in place. A VM that directly hosts a self-hosted Claude Code runner behind the self-hosted Agent Proxy (public beta) therefore needs controls on the machine too. Disable Multipath TCP and the kernel's own DNS lookups, and block two kernel modules, `smc` and `rxrpc`. Then enforce the runner egress rule, the runners' outbound rule, with nftables, which acts as a second layer or, without any network firewall, as the sole one.